**Q: I'm writing a Dockerfile for a custom sandbox image on self-hosted Claude Managed Agents. A colleague mentioned some shell tweaks for the agent's bash tool. What are they, and where do they go?**

Add these lines before any `USER` line:

```dockerfile
ENV histchars=
RUN printf '\nset disable-completion on\n' >> /etc/inputrc
ENV INPUTRC=/etc/inputrc TERMINFO=/etc/terminfo HISTFILE=/dev/null
RUN test -r /etc/terminfo/d/dumb
```

They configure the shell behind the worker's `bash` tool. The empty `histchars` stops `!` from being treated as a history reference. The `INPUTRC` file turns off completion, which would otherwise consume tab characters in commands. `HISTFILE=/dev/null` means no history file is read or written. `TERMINFO` names the directory holding the `d/dumb` terminal description; `/etc/terminfo` fits Alpine with `bash` installed, and other bases need their own directory in both places.